Pausing for more than a day while paging local session data in Anthropic's Compliance API has two different consequences. When listing local sessions, an old token is accepted, yet sessions can be skipped because it is re-evaluated against the current retention boundary. When reading local session messages, tokens expire 24 hours after the first page of the walk (one pass through the pages), and the client must then restart with no `page` parameter. Completing either walk within 24 hours respects these limits on local session `page` tokens.